"Can we just see what it does with one of our listings?" asks the product manager of a vacation-rental site in the middle of a planning meeting. The developer has no project set up, no SDK installed and no wish to assemble HTTP headers while everyone watches.

The playground in the Claude Console answers that request. It is the place to try the Claude API in a browser first, at `platform.claude.com/playground`. The developer can open it on the meeting-room screen and try the listing there.

If the team likes the result, the next stage is calling the Claude API from the site's own code at `https://api.anthropic.com`. That takes a Claude Console account and a way to authenticate, such as running `ant auth login` on the developer's own computer.